An email from the identity team lands in Teresa's inbox with a tenant ID, a client ID, and a note that the application is registered and approved in Microsoft Entra. Teresa runs Claude for Government for a county assessor's office and wants to know where those values go.

They belong in the Microsoft 365 connector, which lets Claude reach Microsoft 365. In the Claude for Government web portal, she does the following:

1. She opens Config, under Settings.
2. Under Integrations, she expands Microsoft 365.
3. She pastes the tenant ID and the client ID.
4. She keeps Azure cloud on Commercial. That value changes only if the Microsoft tenant is in GCC High or DoD.
5. She checks that Access matches what Entra approved.
6. She saves.

Members then connect Microsoft 365 in Claude Desktop with their own work accounts.